# Stored values and inherited values in Claude Tag's Terraform resources

Claude Tag settings, managed through a beta API that only Claude Enterprise organizations can use, exist in two forms. A *stored* value is saved on a particular Slack channel or workspace. An *inherited* value applies when nothing is stored there. Terraform's behavior follows from this split.

Both `anthropic_beta_claude_tag_slack_channel` and `anthropic_beta_claude_tag_slack_workspace` must include a `settings` argument. For `enabled`, `instructions`, `model`, `environment_id` and `guest_policy`, absence from that argument is an instruction to clear. After the apply, the channel or workspace uses the inherited value, and whatever it had stored is lost for good. The extreme case is the empty object:

```hcl
settings = {}
```

One apply of this line resets all five settings to inheritance. (It fails instead if a restricted runner pool's ID is stored in `environment_id`.)

The `enabled` setting shows why "cleared" doesn't mean "off". Claude is on when no settings level gives `enabled` a value, so clearing can move it in either direction:

- A stored `false` that gets cleared switches Claude on, except where the inherited value is also `false`. Writing `enabled = false` is how a configuration keeps Claude off.
- A stored `true` that gets cleared switches Claude off if the inherited value is `false`.

Both forms can be read from Terraform. The data sources for a single channel or a single workspace, which share their names with the two resources, return stored settings. Adding `include_inherited = true` makes them return the settings that take effect once inheritance is resolved.